A team's own targets will probably be harder than the one used for a first trial, the Binder Gauntlet guide warns. A protein that is rigid, has a single domain, is well studied and has a known functional face checks a setup fairly, yet it is an easy case for the design method. The guide to this Anthropic binder design skill says the description fits human PD-L1, whose IgV domain is the sample target.